**Q: I sell through Shopify and the payments settle in Stripe. With both connected, how does growth-pulse avoid counting my sales twice?**

The growth-pulse skill in Anthropic's Small Business plugin addresses this case directly in its rule against double-counting across sources. A Shopify order settled in Stripe is one sale, even though both tools hold data about it. Claude is instructed to pick one revenue source and name it, so the growth report tells you which tool the revenue figure came from and does not add the Shopify order to its Stripe settlement.